**East Asia and Southeast Asia: where does Claude work?**

Fourteen locations. In East Asia, you can access Claude from Japan, Mongolia, South Korea and Taiwan. In Southeast Asia, it is available in Brunei, Cambodia, East Timor, Indonesia, Laos, Malaysia, the Philippines, Singapore, Thailand and Vietnam. Cities such as Tokyo, Seoul, Taipei, Bangkok and Jakarta therefore sit in supported locations. The Claude Help Center article "Where can I access Claude?" names supported places one at a time, so if your destination in the region isn't among these fourteen, search that article for it before you rely on having access.